An on-call engineer at a travel booking site, Kenji, lowers the cap on a noisy test workspace, receives a 200 response, and five minutes later sees its traffic running as fast as before. He is about to send the same request again. The delay is expected: changes made with the Claude API's Set Workspace Rate Limits endpoint, `POST /v1/organizations/workspaces/{workspace_id}/rate_limits/{rate_limit_id}`, take effect within about an hour.

That endpoint sets or clears a workspace's rate-limit overrides for one rate-limit group. Its response shows the group's entry with the request applied, which Kenji can read to check the value he sent. He should allow about an hour before judging whether the new limit is being enforced. For a planned event such as a load test, he can make the change at least that far ahead.